`IChatClient` integration and support for .NET Standard 2.0+ are what a .NET developer finds in Anthropic's C# SDK, which is installed from NuGet as `Anthropic` (latest `13.25.0`). Someone writing Java against the Claude API works with builders and makes asynchronous calls based on `CompletableFuture`. Those traits belong to Anthropic's Java SDK, identified as `com.anthropic:anthropic-java`, with `3.27.0` as its latest version.